A `next_page` value that is always `null`, together with `limit` and `page` parameters that are accepted yet do nothing, means a client needs no pagination loop. That is how the Claude API behaves for `GET /v1/organizations/federation_rules/{federation_rule_id}/workspaces`, known as List Federation Rule Workspaces. The whole set of explicit workspace enablements for the federation rule comes back at once, whatever values those two query parameters hold.